Everything a bike-share operator runs already lives on AWS, and its engineers like to pick up software through AWS Marketplace. They want to group rider complaints that describe the same broken dock in different words, and they ask whether a suitable model can be found there.

Grouping by meaning calls for embeddings, numerical representations of text that let code measure semantic similarity. Anthropic does not offer an embedding model. Claude Platform's embeddings guide describes Voyage AI by MongoDB as one provider and recommends assessing a variety of vendors.

Voyage AI models are available on AWS Marketplace, listed through [MongoDB's seller profile](https://aws.amazon.com/marketplace/seller-profile?id=c9032c7b-70dd-459f-834f-c1e23cf3d092). The engineers should look under MongoDB as the seller. Setup instructions appear in the MongoDB documentation under [Deploy Voyage AI models using AWS Marketplace](https://www.mongodb.com/docs/voyageai/management/aws-marketplace/). This route exists alongside the Atlas Embedding and Reranking API, which uses a model API key from MongoDB Atlas.